**Q: Claude keeps mishearing me in voice mode. Fixes?**

Three things are worth checking when Claude voice mode (beta) isn't recognizing your voice correctly.

1. **Surroundings.** Move to a reasonably quiet spot. If that isn't possible, switch to push-to-talk mode, in which you hold a button while speaking and let go when you are done, so you decide when Claude listens.
2. **Microphone permissions.** Confirm that your device has microphone access enabled for Claude.
3. **Delivery.** Speak clearly and at a normal pace. Slowing down artificially isn't needed, because Claude is designed to follow natural speech patterns.

The default hands-free mode listens continuously and does best when it can detect just one voice.